Marisol runs customer onboarding at a logistics firm that uses Claude Enterprise. Every morning she downloads the latest checklist from the shared drive, copies three ticket threads, and pastes it all into a conversation before she can ask Claude anything useful. By the afternoon the pasted copies are out of date.

What fits her need is a connector. In Claude Enterprise, a connector links Claude to another application, such as a drive, a wiki or a ticket tracker, so members can bring live work context into a conversation without pasting or uploading it. Connectors are built on MCP, an open standard. With the drive and tracker connectors added to the organization, included in her group's role, and connected to her own account, Marisol can ask Claude to fetch the checklist or search the tracker directly.